**Working with Stytch Email Templates via an AI assistant**

Maintaining the Email Templates of a Stytch Project involves four operations, and each maps to one tool. To see every template, an assistant calls `getAllEmailTemplates`. A new template comes from `createEmailTemplate`, a revision goes through `updateEmailTemplate`, and removal uses `deleteEmailTemplate`. The set of four belongs to the Stytch MCP Server, available from the Stytch plugin listed in the Claude marketplace with the tagline "Manage your Stytch Project."